**Knowledge wiki quickstart: one distillation, then answers**

The knowledge wiki quickstart for Claude Managed Agents (beta) handles a document corpus in two phases. First it distills the corpus, a single time, into a knowledge wiki. After that it answers repeated questions from the wiki, at a fraction of the cost. The pattern suits workloads where the same body of documents is queried again and again. Its code is in `managed-agents/knowledge-wiki` within the `anthropics/claude-quickstarts` GitHub repository.